Positive examples, which show Claude communicating with the appropriate level of concision, tend to be more effective on Claude Opus 4.8 than negative examples or instructions telling the model what not to do. They apply when a developer sees a specific kind of verbosity, such as over-explaining, and adds instructions to the prompt to prevent it.